**My federation env vars are set, so the Linked billing sample code should run unchanged, shouldn't it?**

Two values still need replacing. The samples for Linked billing, in beta on the Claude API, contain a sample client ID and a sample redirect URI, and you have to swap in the ones that belong to your OAuth app. This applies to all of the samples, whether SDK, CLI, cURL requests to the Claude API, or requests to `auth.claude.com`.

Open your app's page in the Claude Console to find both the client ID and the redirect URI, and copy them over the sample values. The credentials in your environment, such as the file named by `ANTHROPIC_IDENTITY_TOKEN_FILE`, are a separate requirement.